# How to claim the monthly API credits from a Max, Ultra, or Team plan

Claude's Max, Ultra, and Team plans include monthly credits for the Claude Platform. You claim them by linking a Claude Console organization, which then receives the credits.

## Check these first

- Your subscription is active and in good standing.
- If you are a new subscriber, you have been on an eligible plan for seven days.
- On Max or Ultra, you are the subscriber. On Team, you are a Primary Owner or Owner.
- In the Console organization you want to link, you hold the Owner, Admin, or Billing role.

It is best to sign in to the Claude Console with the email address that you use on claude.ai.

## Steps

1. Open claude.ai. Max and Ultra subscribers go to **Settings > Billing**. Team Owners and Primary Owners go to **Organization settings > Billing**.
2. Find the **API credits** section and select "Link organization."
3. Pick the Console organization that should get the credits, or create a new one.
4. Read the Supplemental Credit Terms, then link the organization.

The credits show up in that organization's balance and are ready to use.

## Choose carefully at step 3

A plan can be linked to one Console organization only, and a Console organization can take credits from one plan only. You can't swap the linked organization on your own afterward; changing it means contacting support. Select the organization where you intend to build.

If the linking flow shows errors, try again in a few hours.